**Path to the voice profile from a SKILL.md in the Small Business plugin?**

Use this relative path:

```
../../shared/voice-profile.md
```

That is the reference the Small Business plugin specifies for a SKILL.md that needs the shared voice profile. It points to `small-business/shared/voice-profile.md` in Anthropic's knowledge-work-plugins GitHub repository. The file describes the business owner's writing voice, learned once from real samples, and skills such as `outreach-composer`, `inbox-manager` and `invoice-chase` read it before writing in the owner's name. Pointing at the one shared file means a correction recorded in it applies to every skill that reads it.